**Workshop notes: how alike are the Python and TypeScript Claude API exceptions?**

At the level of individual statuses, the two Anthropic SDKs agree, and Ruby agrees with them. All three use `BadRequestError` (400), `AuthenticationError` (401), `PermissionDeniedError` (403), `NotFoundError` (404), `UnprocessableEntityError` (422), `RateLimitError` (429), `InternalServerError` (500 or higher) and `APIConnectionError` (network). The prefix is what changes: `anthropic.` for Python, `Anthropic.` for TypeScript, `Anthropic::Errors::` for Ruby.

The class hierarchy is where they part. Python has two base classes, `APIError` and `APIStatusError`, while TypeScript has `APIError` and no `APIStatusError`. A typical Python handler wraps `client.messages.create(...)` in `try` and lists four clauses: `anthropic.NotFoundError` for a 404 such as a bad model ID, `anthropic.RateLimitError` to back off and retry on a 429, `anthropic.APIStatusError` to `print(e.status_code, e.message)` for any other non-2xx response, and `anthropic.APIConnectionError` at the end for a network failure before a response.

A TypeScript version cannot keep that sequence. `Anthropic.APIError` replaces the missing `APIStatusError` as the last resort. In TypeScript `APIConnectionError` is also a subclass of `APIError`, so an earlier `APIError` test would match connection failures too, and the connection test has to move ahead of it.

```typescript
function describe(err: unknown): string {
  if (err instanceof Anthropic.NotFoundError) return "not found";
  if (err instanceof Anthropic.RateLimitError) return "rate limited";
  if (err instanceof Anthropic.APIConnectionError) return "network";
  if (err instanceof Anthropic.APIError) return "other API error";
  throw err;
}
```

In summary, the first two positions match across the languages, and the connection check moves from fourth place in Python to third in TypeScript.